**Should all our Agent Skills share one level of detail for consistency?** *I'm drafting a team style guide and wanted a single standard.*

A single level would fit some tasks badly. How specific a Skill's instructions should be depends on two properties of the task: its fragility (how easily it goes wrong) and its variability (how much the right approach changes). The latitude you leave Claude is called its degree of freedom.

- Low freedom suits operations that are fragile and error-prone, such as a database migration.
- Medium freedom suits tasks where a preferred pattern exists and some variation is acceptable, such as generating a report.
- High freedom suits tasks where multiple approaches are valid, such as a code review.

Have your guide ask authors to classify the task first and then choose the level.